A print shop keeps one physical server in the back office, and its quote-drafting tool runs there with no containers. A friend's example for fetching an identity token in code points at a socket under `/tmp`, and the developer wonders whether that address applies.

It doesn't, because `unix:///tmp/swa-agent/public/api.sock` is the Kubernetes location. The tool authenticates to the Claude API through Workload Identity Federation with Idira Secure Workload Access (SWA). Its token provider, a function passed to the Anthropic SDK, fetches the JWT-SVID (a short-lived JWT carrying the SPIFFE ID) from the SWA Agent's socket. On VMs and bare-metal hosts, that socket is under `/run`:

```bash
export SPIFFE_ENDPOINT_SOCKET="unix:///run/swa-agent/api.sock"
```

Other programs share this server, so limit which processes can reach the socket. Fetching the workload's JWT-SVID is enough to call the Claude API as the quote-drafting tool.